# The commands of `mcp-publisher`

Publishing a Model Context Protocol (MCP) server to the MCP Registry, which is currently in preview, means submitting a metadata file named `server.json`. The official CLI for this job is `mcp-publisher`, available through Homebrew or as a pre-built binary. Every invocation has the form `mcp-publisher <command> [arguments]`, and there are six commands.

| Command | Purpose |
| - | - |
| `init` | Create a `server.json` file template |
| `validate` | Validate `server.json` without publishing |
| `publish` | Publish `server.json` to the registry |
| `status` | Update the status of a server version |
| `login` | Authenticate with the registry |
| `logout` | Clear saved authentication |

Running `mcp-publisher --help` prints these commands, which also makes it the check that the tool is installed correctly. Appending `--help` to a command, as in `mcp-publisher status --help`, gives more information about that command.

Two of the six prepare the ground for `publish`. The first is `mcp-publisher init`, which runs in the server's project directory. It fills in some information derived from the project, but its output is a template that the author opens and edits as necessary.

The second is `login`. The Registry supports multiple authentication methods, and `mcp-publisher login github` selects the GitHub-based one. The terminal prints a code such as `ABCD-1234` and waits for authorization. The author visits `https://github.com/login/device`, enters that code, and authorizes the application. The terminal then reports:

```text
Successfully authenticated!
✓ Successfully logged in
```

The `logout` command later clears the saved authentication.